To show another participant's shared screen or window, a Zoom Video SDK for Windows app handles `onUserShareStatusChanged` and uses the object delivered there. Rendering into a window (an HWND) starts with `subscribeWithView(hwnd, aspect)` and stops with `unSubscribeWithView(hwnd)`, while plain `subscribe()` and `unSubscribe()` turn the subscription on and off. For the share canvas, `getShareCanvas()` gives an `IZoomVideoSDKCanvas*`; for raw share data, `getSharePipe()` gives an `IZoomVideoSDKRawDataPipe*`. `getShareType()` reports a `ZoomVideoSDKShareType` such as screen or window. According to the Zoom plugin's Windows API reference, that callback object is an `IZoomVideoSDKShareAction`.